A landscaper's freelance designer keeps asking what the ad should look like, and the landscaper never knows what to tell her. He also cannot remember which green his logo uses.

The ad-manager skill in Anthropic's Small Business plugin includes a sample creative brief, written for a made-up company, Okonkwo Mechanical. Its fields show what a designer receives:

```
Message:
Format:
Visual:
Text on art:
Secondary:
Brand:
Avoid:
Deliverables:
```

In the sample, "Avoid" lists things like cartoon thermometers, and "Deliverables" reads "Both sizes, PNG." For the brand field, the skill tells Claude to confirm colors, logo and fonts against what the owner has actually used before. If none is on file, Claude asks once and notes it rather than picking, so the landscaper's green is asked about instead of guessed.